**I'm writing a parser for `input_transformations`. Which fields identify a stale thinking block that Claude actually received?**

Three fields: `type`, `path`, and `reason`. The array appears in Claude API responses when you send the beta header `thinking-binding-controls-2026-08-01`. With `prefix_mismatch_behavior` unset, a model such as Claude Sonnet 5.5 may accept thinking that failed the prefix check (its `system`, `tools`, or earlier messages changed after Claude produced it). That block is reported like this:

```json
{
  "type": "thinking_mismatch_allowed",
  "path": "messages.1.content.0",
  "reason": "prefix_binding_mismatch"
}
```

Match on `type` equal to `"thinking_mismatch_allowed"`. The `path` shown is one example value, and it names the block concerned. Loop over the whole array instead of reading only the first element, because each failing block that reached Claude gets an entry of its own.